**Accepted block, missing tool adjustments**

A request on `claude-fable-5-1` includes a compaction block and succeeds, yet the tool adjustments made earlier in the conversation are not in effect. Acceptance tells you little here, because the Claude API takes a block that lacks its record of tool changes and simply applies nothing. The fix is to state those changes again. When the record is there, the API reapplies it on every request that includes the block. Under the `compact-2026-09-04` and `inline-tools-2026-09-15` betas, the field to look for in the block is `tool_changes`.